**Q: Our plugin already exists in the organization. How do I add a new version to it in Go, and how do I see its versions afterward?**

Both jobs belong to the beta sub-resource `client.Beta.Organization.Plugins.Versions` in the Anthropic Go SDK. To create a version, call `Versions.New` with a context, the plugin ID and `anthropic.BetaOrganizationPluginVersionNewParams`. It sends POST /v1/organizations/plugins/{plugin_id}/versions and returns `*anthropic.BetaPluginVersion`.

To see the versions, call `Versions.List` with a context, the plugin ID and `anthropic.BetaOrganizationPluginVersionListParams`. That sends GET to the same path and returns a cursor-paginated `*pagination.PageCursor[anthropic.BetaPluginVersion]`.

```go
created, err := client.Beta.Organization.Plugins.Versions.New(ctx, pluginID, newParams)
page, err := client.Beta.Organization.Plugins.Versions.List(ctx, pluginID, listParams)
```